**One of our AWS accounts already serves end customers with Enterprise Frontier Safeguards. It's the account we know best, so I'd like to reuse it for zero data retention on Amazon Bedrock. Is that fine?**

Pick another AWS account. An account that is already serving end customers with Enterprise Frontier Safeguards shouldn't be the one you choose for end-customer zero data retention (ZDR) on Amazon Bedrock.

A related caution applies later in ZDR setup, when you change an account's retention mode to `none`. If the account, or a project, was set up for Enterprise Frontier Safeguards, check with your Anthropic account team before you alter its mode.